`financialIssue` is the TRES Finance GraphQL query that the tres-cost-basis skill (TRES Finance plugin for Claude Code) uses to fetch financial issues. These are problems detected during cost basis calculation, such as negative balances, missing fiat values and circular transfers. It accepts `limit`, `offset` and `severity`, and returns `totalCount` along with result rows.

```graphql
query FinancialIssues($limit: Int, $offset: Int, $severity: String) {
  financialIssue(limit: $limit, offset: $offset, severity: $severity) {
    totalCount
    results {
      id
      type
      severity
      message
      balanceImpact
      assetClass { id symbol name }
      internalAccount { name }
      tx { identifier timestamp }
      subTx { id amount }
    }
  }
}
```